Olumide manages the laptops at a logistics company. He wants developers to get into Claude Code with the same company login that they use for other tools, and he is tired of maintaining a small script on every machine that hands out credentials.

Claude Code 2.1.347 added company sign-in through device management. An administrator sets two values in managed settings, the settings that the company controls:

- `inferenceIdpOidc`
- `ANTHROPIC_BASE_URL`

With both set, people sign in through the company's identity provider, and no `apiKeyHelper` script is needed. Olumide puts the two values into the managed settings that he delivers through device management, and developers then sign in with the identity provider instead of depending on his script.